**Is it Anthropic or AWS behind my managed agent?**

To find out which company operates the agent service you are calling, look at the cloud platform you access it through. Anthropic is the operator for Claude Managed Agents (beta) on two of them, namely Claude Models on Google Cloud (Anthropic managed) and Claude Platform on AWS. If AWS is operating the service instead, you are using Claude Managed Agents through Amazon Bedrock.